**Worked example: fixing a race condition with specialist agents**

A team uses Claude Managed Agents (beta, Python SDK) to repair a lost-update bug. The job involves distinct skills, so each skill has a dedicated agent with its own model, a narrow `system` prompt and a minimal tool set:

- **Engineering lead** on `claude-opus-5-6` plans and edits code.
- **Concurrency reviewer** on `claude-sonnet-5-6` has only `read`, `glob` and `grep`.
- **Test writer** on `claude-sonnet-5-6` adds and runs tests, with `web_fetch` and `web_search` disabled.

The two specialists are created first, since the roster lists their IDs. With `reviewer` and `test_writer` holding the results of those `client.beta.agents.create` calls, the lead's own create call receives a `multiagent` block that turns it into a coordinator:

```python
multiagent={"type": "multiagent_20261001",
            "subagents": {"type": "enabled",
                          "predefined_agents": [reviewer.id, test_writer.id, {"type": "self"}]},
            "workflows": {"type": "enabled"}},
```

Here `subagents` governs delegated threads, `workflows` governs workflow runs, and `{"type": "self"}` permits copies of the lead.

The intended session proceeds in five moves:

1. The lead makes the code change itself.
2. It sends one review brief, containing the changed paths and the invariants that must hold, to several reviewer threads. The reviewer appears once on the roster, yet it can be spawned many times, and each context-isolated thread gives an independent pass.
3. It hands the test writer a self-contained brief with the module path, the behavior to pin down and the test command. All agents share the container and filesystem, so paths are enough to point at the code.
4. When reports return, the lead removes duplicate findings and checks every remaining one against the code.
5. The lead applies the fix and writes the summary, delegating neither.